A tabletop-campaign assistant built on Claude is supposed to save facts about players' characters to a memory store and recall them in later sessions. Its eval command finishes cleanly and prints a low score, and the developer is eager to begin rewriting prompts to raise it.

A runnable eval is not yet a trustworthy one. Before spending a round of `/claude-api hillclimb`, the loop of changing an app and re-scoring it on a fixed eval, the developer should rule out that the harness (the code that runs and scores the cases) is giving misleading results. Here, one probe is to write a value to the memory store and read it back through the same path the eval uses. Hill-climbing on a broken measurement is worse than not climbing at all, because it "improves" an artifact, declares victory and ships nothing.